**What the Fable 5.1 and Mythos 5.1 system card contains**

Two subjects make up Anthropic's system card for Claude Fable 5.1 and Claude Mythos 5.1. The first is the safety evaluations of the models. The second is the deployment decisions made for them, so the card reaches beyond evaluation results alone. Both subjects are treated for both models in the document at https://www.anthropic.com/claude-fable-5-1-mythos-5-1-system-card. For context, Claude Mythos 5.1 is Claude Fable 5.1 for verified organizations: it is the same model, limited to organizations that Anthropic's verification programs have verified.